**Q: Microsoft Learn MCP Server: it's remote rather than local, right? Which transport?**

Right, the Microsoft Learn MCP Server is a remote MCP server, and the transport it uses is streamable HTTP. Both details appear on the Microsoft Learn plugin's page in the Claude marketplace, which says: "It is a remote MCP server that uses streamable http." A client such as GitHub Copilot or another AI agent connects to the remote server over streamable HTTP and uses it to bring in information from Microsoft's official documentation, whether by searching the docs, fetching a complete article or searching code samples.